**Q: I added a tool with a dated `type` in a message, then removed it. Surely I can stop sending that tool's beta header now?**

Keep sending it. With the Claude API beta `inline-tools-2026-09-15`, tool changes are appended as `role: "system"` messages and never rewrite what came earlier. Withdrawing a tool with `tool_removal`, or replacing it with a newer definition, leaves the original `tool_addition` and its definition in the history.

Every later request therefore still contains that dated tool `type`. If the type needs a beta header, that header belongs on all remaining requests of the conversation, whether or not the tool is still active. Deleting the old definition message is no shortcut, because that is an edit to the history for the preserved-thinking prefix check.